**Our support agent needs a tone guide from its very first run. Must it learn that over a few sessions, or can I load it up front in Claude Managed Agents?**

Load it up front. A memory store (public beta) is a workspace-scoped collection of small text documents that persists across Managed Agents sessions, and you can optionally seed it before any session runs. In the Python SDK, the store ID is the first positional argument, followed by `path` and `content`:

```python
client.beta.memory_stores.memories.create(
    store.id,
    path="/tone_guide.md",
    content="Answer in short paragraphs. Greet the customer by first name.",
)
```

Each memory is one text file of at most 100KB, so prefer many small files. The SDK sets the `agent-memory-2026-07-22` beta header automatically. Keep credentials, API keys and tokens out, because memories are returned verbatim into later sessions.